Before emailing a dental-supply retailer to reconnect its account, the maintainer of a catalog-writing tool rereads the error: "The refresh succeeded, but the new tokens could not be saved." No relinking is needed if the tokens were captured. In Anthropic's Python refresh sample for Linked billing (Claude Platform OAuth, beta), that `RefreshOnHoldError` carries the fresh tokens in `new_tokens`:

```python
try:
    access_token, expires_at = refresh_connection(connection_id)
except RefreshOnHoldError as error:
    if error.new_tokens is None:
        raise
    save_tokens(connection_id, error.new_tokens)
```

A set `new_tokens` means only the secret-store write failed. Store those tokens, and don't refresh again, because the old refresh token has been replaced. The sample reaches this point after five `save_tokens()` attempts, waiting 1, 2, 4, and 8 seconds between them. Its write loop catches `OSError` as a placeholder; substitute the error type that the tool's own secret store raises.